**Questions and answers: names, URLs and credentials in Claude in Microsoft Foundry**

*What do I have to create before I can call Claude through Microsoft Foundry?*
Two things, in order. The first is a Foundry resource, the container for security and billing configuration. The second is at least one Claude deployment inside that resource. A deployment is the model instance that your API requests reach.

*What goes in the `model` parameter?*
The name of your deployment. Foundry proposes the model ID as the name, so if you accept the default, the two are identical. If you type your own name, such as `my-claude-deployment`, that name goes in `model` in place of the model ID.

*Can I rename a deployment later?*
No. The name is fixed once the deployment has been created.

*Am I limited to one deployment for each model?*
No. The same Claude model can be deployed several times under different names, which lets you manage separate configurations or rate limits.

*Which name appears in the endpoint URL?*
The resource name. Endpoints follow the pattern `https://{resource}.services.ai.azure.com/anthropic/v1/*`, and `{resource}` stands for the name of your Foundry resource. The deployment name travels in the `model` parameter instead.

*How do I authenticate?*
Claude in Microsoft Foundry accepts API keys and Microsoft Entra ID tokens. There is one exception to the free choice: use Entra ID tokens when you call Claude Mythos models.

*Does switching from a key to Entra ID change the URL?*
It does not. Both authentication methods use the same endpoint format.